Anthropic's Beneficial Deployments team works with organizations that support small business owners and entrepreneurs. The reason Anthropic gives is its belief that AI adoption among small businesses could have significant public benefit through economic growth and employment. The company stated this in announcing the fall release of Claude for Small Business, its set of connectors and workflows for small business owners.